stderr, the standard error stream, became the destination for API errors in version 2.17.0 of Anthropic's `ant` CLI, released on 2026-12-07. Earlier versions printed them on stdout. A script that reads an error's JSON from stdout has to read it from stderr instead. This shell line, where `"$@"` stands for any `ant` arguments, sends the two streams to separate files:

```sh
ant "$@" > result.out 2> error.json
```